**0.20.0 is up. Can we turn transaction pooling back on tonight?**

*We moved self-hosted Claude Managed Agents to PgBouncer session mode for the upgrade and want our old pooling back, though we haven't ruled out a rollback.*

Hold off until you have. Transaction mode is available again once you're sure you'll keep 0.20.0, and only on PgBouncer 1.26 or later. The old release can stall behind 1.26 or later in that mode, and 0.20.0 can end agents' sessions permanently on an earlier PgBouncer.

For anyone earlier in this process: after moving to session mode or to a direct database connection, let any restart finish and then start a session. That is the check that your servers work.